**Reference note: two roles for environment variables in srt on Windows**

Environment variables meet the profile read grant of the Anthropic Sandbox Runtime (srt, Windows alpha) in two directions: some are handed out, and some are read in.

**Handed out, to locate configuration.** A sandboxed process has a separate profile, so this call returns variables pointing tools at the user's existing files:

```
windowsProfileReadEnv(getWindowsProfileReadStatus({ srtWin }), yourEnv)
```

The set is `NPM_CONFIG_USERCONFIG`, `PIP_CONFIG_FILE`, `MAVEN_ARGS`, `GIT_CONFIG_GLOBAL` (git 2.32+, replacing both global files, skipped if the user set it), `RUSTUP_HOME` and `CARGO_HOME`. None is set by the library; the caller chooses which to pass. The last two name directories, using the user's own value or else `%USERPROFILE%\.rustup` and `%USERPROFILE%\.cargo`, and appear only if the directory exists and the grant reaches it. A location outside the profile is not offered, nor is the default substituted. Lacking `RUSTUP_HOME`, rustup's shims find no toolchain.

**Read in, to protect credentials.** When a store has been moved inside the profile, the grant also protects what these name: `GNUPGHOME`, `DOCKER_CONFIG`, `AZURE_CONFIG_DIR`, `GH_CONFIG_DIR`, `AWS_SHARED_CREDENTIALS_FILE`, `AWS_CONFIG_FILE`, `NETRC`, each file in `KUBECONFIG`, the `keys.properties` files under `GRADLE_USER_HOME`, and the credentials files under `CARGO_HOME`. Other variables are not followed, so those places need `--exclude`.

`CARGO_HOME` plays both roles. Pointed at the real, read-only directory, it lets cargo build `--offline` from cached content but not extend the registry cache or install binaries. According to the README this trade is intended, because cargo downloads through the Windows TLS stack, which fails under the sandbox token, so an empty writable cache would gain nothing.